**On redeploys I just kill my Python `EnvironmentWorker` process. That's fine for a self-hosted Claude Managed Agents sandbox, isn't it?**

Cancel the `worker.run()` task instead. Cancellation lets the worker stop its in-flight work item and upload changed memory files before it exits, which is the cleanup you want on a redeploy.

Wire both SIGINT and SIGTERM to the task's `cancel` method, then await the task while suppressing the resulting `asyncio.CancelledError`. This goes inside your async function, where `worker` is your `EnvironmentWorker`, with `asyncio`, `contextlib` and `signal` imported:

```python
task = asyncio.create_task(worker.run())
loop = asyncio.get_running_loop()
for signum in (signal.SIGINT, signal.SIGTERM):
    loop.add_signal_handler(signum, task.cancel)
with contextlib.suppress(asyncio.CancelledError):
    await task
```